**Q: I use the egress policy in the Claude Enterprise MCP tunnel Helm chart. One MCP server runs in the release's own namespace, so it's allowed automatically and I only list the outside ones, correct?**

Not once you start listing servers. A default rule allows pods in the release's namespace, but your first entry under `networkPolicy.egress.mcpServers` ends that rule. List all of your MCP servers, including the one in the same namespace.

An entry identifies a server by pod labels and namespace, or by CIDR range, each with a port:

```yaml
networkPolicy:
  egress:
    enabled: true
    mcpServers:
      - {labels: {app: docs-mcp}, namespace: docs, port: 8080}
      - {cidr: 10.0.12.7/32, port: 9000}
```

Replace these sample entries with your own servers in `values.yaml`.